**Structure of Anthropic's Enterprise AI Transformation Guide for Life Sciences?**

The Enterprise AI Transformation Guide for Life Sciences, Anthropic's playbook for AI in regulated science, has four numbered parts:

1. "Lay the foundation," about building the architecture that makes AI deployments stick.
2. "Launch a pilot," about choosing the right projects and learning rigorously from each one.
3. "Scale impact," about moving from isolated wins to AI across discovery, clinical and regulatory work.
4. "Real results," which gives before-and-after numbers from four organizations.